To save effort, the maintainer of a 3D-printing shop's assistant added background slicing jobs without touching the model setting, which still points at a model older than Claude Opus 4.8. Every request now fails with a 400 error.

Background jobs of this kind use async tools on the Claude Messages API, and the model has to support them. Claude Opus 4.8 (`claude-opus-4-8`) and newer models do. On an older model, any of three things in a request returns a 400 error: the wait tool (`{ "type": "wait_20261101", "name": "wait" }`, which Claude calls when it has nothing to do until a result arrives), a running result (a `tool_result` with `status: "running"`), or a late result (any later result for the same call). Switching to a supported model such as `claude-opus-5-6` removes that cause. No beta header is missing, since async tools need none of their own.